**Q: Surely the vector is all I need to store in Pinecone for my Claude RAG agent? Saving the chunk text too seems redundant.**

The text is needed, because it is what the retrieval tool hands back to the agent. In the Claude Cookbook tutorial "Claude RAG agents with LangChain v1" (March 14, 2024, Python, `pinecone-client` 3.1.0), every chunk was upserted with a unique ID and three metadata fields. With `batch` as a pandas slice of the `jamescalam/ai-arxiv2-chunks` dataset:

```python
ids = [f"{x['doi']}-{x['chunk-id']}" for i, x in batch.iterrows()]
metadata = [
    {"text": x["chunk"], "source": x["source"], "title": x["title"]}
    for i, x in batch.iterrows()
]
```

The ID joins the paper's `doi` and its `chunk-id`, giving values such as `2401.09350-1`. At search time, the tutorial's `arxiv_search` tool queries with `include_metadata=True` and reads `x["metadata"]["text"]` from each match as the retrieved content.